**Is there a Compliance API endpoint that logs outbound connections from a cloud session?**

No. When a Claude Enterprise chat continues in a session in the cloud, none of the Compliance API endpoints lists the network connections the session attempts. Your only view of network activity is through the tool calls and tool results that the endpoints return.

In Get chat messages, those appear in a message's `content` as `tool_use` blocks, which give the tool's `name` and `input`, and `tool_result` blocks, which give the output and are matched by `tool_use_id`. If Claude delegated to a subagent, that subagent's connector and web calls are in the remote session transcript.